**What rules apply once I drop `user_ids[]` from List chats?**

*Moving my Compliance API script to organization-wide queries. A checklist of gotchas would help.*

There are four for a Claude Enterprise organization-wide query:

- Backward paging with `before_id` is not supported.
- The `project_ids[]` filter is unavailable.
- Time bounds have to match the sort key. Use `created_at.*` bounds with `order_by=created_at`, which is the default, and `updated_at.*` bounds with `order_by=updated_at`.
- Cursors are opaque and tied to the sort key. An `after_id` issued under one `order_by` value gets a 400 error if you send it under the other.

If your script stores cursors, keep track of which `order_by` value produced each one.